**I'm sketching a skill that builds little web apps. My guess is the starter HTML and React files belong in `references/`, since Claude has to refer to them. Is that how the skill-creator guide handles it?**

It puts them in `assets/` instead. The skill-creator guide in the plugin-dev plugin (anthropics/claude-plugins-official) works through a `frontend-webapp-builder` skill for queries like "Build me a todo app" or "Build me a dashboard to track my steps." Writing a frontend webapp requires the same boilerplate HTML/React each time, so an `assets/hello-world/` template containing the boilerplate project files would be helpful to store in the skill.

In the guide, assets are files used within Claude's output, while `references/` is for documentation loaded into context as needed.